# Which Request Form Lists Skill Versions on Your Platform?

List Skill Versions, a beta endpoint of the Claude API, returns one skill's versions in pages through `GET /v1/skills/{skill_id}/versions`. That path ends the URL on all four platforms below, but the host, the path prefix and the credentials differ. Pick the curl form that matches where you reach Claude.

**The Claude API directly** takes an Anthropic API key as a bearer token.

```bash
curl https://api.anthropic.com/v1/skills/$SKILL_ID/versions \
    -H 'anthropic-version: 2026-10-21' \
    -H "Authorization: Bearer $ANTHROPIC_API_KEY"
```

**Claude Platform on AWS** signs the request with AWS credentials (SigV4) and names the workspace in a header.

```bash
curl https://aws-external-anthropic.$AWS_REGION.api.aws/v1/skills/$SKILL_ID/versions \
    -H 'anthropic-version: 2026-10-21' \
    --aws-sigv4 "aws:amz:$AWS_REGION:aws-external-anthropic" \
    --user "$AWS_ACCESS_KEY_ID:$AWS_SECRET_ACCESS_KEY" \
    -H "x-amz-security-token: $AWS_SESSION_TOKEN" \
    -H "anthropic-workspace-id: $ANTHROPIC_AWS_WORKSPACE_ID"
```

**Google Cloud (Anthropic managed)** places the project and workspace in the URL, and the bearer token comes from gcloud.

```bash
curl https://claude.googleapis.com/v1/projects/$ANTHROPIC_GOOGLE_CLOUD_PROJECT/locations/global/workspaces/$ANTHROPIC_GOOGLE_CLOUD_WORKSPACE_ID/invoke/v1/skills/$SKILL_ID/versions \
    -H 'anthropic-version: 2026-10-21' \
    -H "Authorization: Bearer $(gcloud auth application-default print-access-token)"
```

**Microsoft Foundry** uses the resource's host, adds `/anthropic` before the path, and sends the key in `api-key`.

```bash
curl https://$ANTHROPIC_FOUNDRY_RESOURCE.services.ai.azure.com/anthropic/v1/skills/$SKILL_ID/versions \
    -H 'anthropic-version: 2026-10-21' \
    -H "api-key: $ANTHROPIC_FOUNDRY_API_KEY"
```

Apart from credentials, the endpoint defines three headers, each optional: the string `anthropic-version`, the string `anthropic-workspace-id`, and `anthropic-beta`, an array of `AnthropicBeta` values. All four commands send `anthropic-version: 2026-10-21`. Only the AWS command includes `anthropic-workspace-id`, and none of them includes `anthropic-beta`.